Players stuck in an escape room ask a hint bot for help, and with ten minutes left the bot should become more generous. The developer does this by rewriting the bot's top-level instructions, after which the cached conversation is no longer reused.

Claude's prompt cache follows the order `tools`, `system`, `messages`, and an edit invalidates that level and everything after it. On a model that supports mid-conversation system messages, leave the tools and system prompt as first sent and append a `{"role": "system"}` message whose text is the new hint policy. The cached prefix still matches.

Claude Sonnet 5 does not offer mid-conversation system messages. On a model without them, one option is migrating to a model that has them. Otherwise, edit directly and accept the invalidation. On models with preserved thinking, such an edit can also cause a 400 error when thinking blocks are sent back.